A customer-support team merges two small plugins into one. Both halves had a skill called `triage`, and one skill's summary line includes an `<example>` tag copied from a prompt. The upload fails with `400`.

Uploads to the Plugins API for Claude Enterprise organizations check every `SKILL.md` in `skills/` or in a path that the manifest lists under `skills`. Each needs valid YAML frontmatter with a `name` and a `description`, and neither value may contain XML tags. Names must also be unique: no two skills, no two commands and no two agents can share one. The team renames one skill and removes the tag:

```yaml
---
name: billing-triage
description: Sorts billing tickets by urgency.
---
```

For commands and agents, a subfolder of `commands/` or `agents/` becomes part of the name. The exception is a file or subfolder that the manifest names directly.